# Keep, change, recheck: sorting existing Claude API code

Code written for the Claude API falls into three piles when it moves to Claude Models on Google Cloud (Anthropic managed).

## Keep

- Request bodies and the code that parses responses.
- Streaming logic.
- The `anthropic-version` and `anthropic-beta` headers.
- Model ID strings. The offering has no IDs of its own, so `claude-sonnet-5-6` means Claude Sonnet 5.6 in both places.
- Your deprecation calendar, since the offering follows the Claude API's lifecycle schedule.

## Change

SDK code needs a new import and a new client constructor, because a Claude API sample creates the Claude API client and reads an API key. The Python replacement uses the beta client:

```python
from anthropic import AnthropicGoogleCloud

client = AnthropicGoogleCloud()
```

cURL samples need three edits:

| Part | What to send | What to drop |
| --- | --- | --- |
| Base URL | The project-scoped URL on `claude.googleapis.com` | `https://api.anthropic.com` |
| Authentication | `Authorization: Bearer` with a Google access token | The `x-api-key` header |
| Workspace | The workspace ID as part of the URL | The `anthropic-workspace-id` header |

## Recheck

Large payloads deserve a second look. Messages requests and Token Counting requests have a lower size limit here than on the Claude API, so a request that fit before may not fit now. The API overview lists the figure under its request size limits.

Search the code for `claude-opus-4-5-20251101` as well. Claude Opus 4.5 is available on this offering, but it is deprecated, and moving doesn't give it a different schedule.